**Q: Auto-connect to our MCP server fails somewhere and I can't tell where. Is there a way to see what Claude is actually sending?**

Run the connection test. In Claude's auto-connect setup for the connector, click **Test connection** under **Connection status**. This Enterprise Managed Auth test reports:

- which step failed
- what Claude sent and what it received
- the decoded claims of the identity assertion, the signed JWT that Claude presents to your authorization server

Register the issuer in your test workspace first, either with **Connect** (express admin setup) or by hand. When your server rejects a valid assertion with `access_denied`, administrators see your `error_description` in this test. Use a Team or Enterprise plan organization, signed in as an Owner or Primary Owner.